AI applications need a way to connect with tools and data sources that sit outside them. Anthropic created an open standard for that purpose, so that assistants like Claude can make these connections in a standardized way. That standard is called the Model Context Protocol (MCP). It is written for AI applications in general, and Claude's own connectors are built on it.